Operators in Chicago may want risk detection emails from self-hosted Claude Managed Agents to show local times, and the daily review of agent sessions to follow their zone instead of its default of 6:00 AM UTC. One setting handles both. Put an IANA time zone in `console.timezone`, whose default is `UTC`, then apply the change:

```yaml
console:
  timezone: America/Chicago
```

Its environment variable is `CMA_CONSOLE__TIMEZONE`, but Docker Compose and Kubernetes deployments should use the server's settings file.